The stream URLs of Claude Managed Agents (beta) are `GET /v1/sessions/{session_id}/events/stream` for a session and `GET /v1/sessions/{session_id}/threads/{thread_id}/stream` for a session thread. If either returns 404, work through three checks. First, confirm the path; `/threads/{thread_id}/events/stream`, for instance, is not an endpoint. Second, confirm each ID in the URL. Third, confirm that the request includes the managed-agents beta header, `managed-agents-2026-04-01`, since thread endpoints don't exist for a request that has none.